Questions about legal work can be answered in Claude from live matter data and from information extracted from executed documents, for those who are clients of Carta Law. The capability comes from the Carta integration, whose Claude marketplace listing describes it. A client asks about their own legal work, and the answer draws on those two kinds of material.